A lookup in an internal dashboard has started returning 404, and Omar, a support engineer at a hotel booking company, has to explain why. The dashboard shows which Slack channel a package of Claude's access is linked to, using an identifier that it saved earlier.

The call is Get Bundle Target in the beta Claude Tag API. A Bundle holds Plugins, repositories, credentials and domains, and a Bundle Target is its attachment to a Slack channel or workspace.

```
GET /v1/organizations/claude_tag/bundles/{bundle_id}/targets/{target_id}
```

The endpoint returns one Bundle Target. It returns 404 when `target_id` is the identifier of another Bundle's Bundle Target, and also when the Bundle Target was detached. Omar has two things to check: whether the dashboard paired the saved `target_id` with the wrong `bundle_id`, and whether someone has since detached the Bundle from that channel.